Vital Care Finder, a plugin listed in the Claude marketplace for finding and comparing doctors in the United States, provides two tools. Their names are `find_doctor` and `find_insurance_plan`. These are the tools that the plugin's marketplace listing names, alongside its description of searching for primary and specialist care by specialty, medical need, location, and insurance plan.